**If the LP statement and the NAV pack disagree in a nav-tieout run, I assume the statement wins, since that's the finished document. Correct?**

No, it is the other way round. The nav-tieout skill, from the statement-auditor plugin in Anthropic's financial-services repository, sets out the roles in two sentences: "The generated statement is the thing under test. The NAV pack is the source of truth." The statement prepared for the limited partner (LP) is the document being checked, and the fund's NAV (net asset value) pack is the standard it is checked against. When a line on the statement differs from the value that Claude recomputes from the NAV pack, the skill calls for a flag on that statement line.